# The `_data.jsonl` file in dashboard and film downloads

When the Claude Compliance API's Download Code Artifact Content endpoint returns a ZIP archive for a Claude Data dashboard (`claude_dashboards`) or a Claude Motion film (`claude_motion`), the archive also carries the Artifact's content in `files/_data.jsonl`. Each line is a JSON object with a `type`. A `record` line has `collection`, `key` and `data`, and the final `end` line has `whole`. If records may be missing, the file is named `files/_data.partial.jsonl` and `whole` is `false`.

## What the file leaves out

Uploaded files are not part of this file. A record can still point to one by holding its address, and a record can contain a small image, font or sound. Three further kinds of content are excluded: the private content of each person, results saved by other organizations, and every collection that the app does not export. The file also covers current content only, so earlier versions, a dashboard's drafts and a film's other variants are absent.

## What the file can reveal

Leaving out private content does not make the records anonymous, because records can identify people. A dashboard's saved query results have a specific origin as well: their rows were fetched using a single member's access to a data source.

## How stable the format is

Each app defines its own format for `collection`, `key` and `data`, and that format can change without notice. A program that reads the file should skip any line type or field that it does not recognize instead of treating it as an error.